**The `claude_tag_categories[]` filter in Get Cost By Dimension**

`claude_tag_categories[]` narrows the Claude API's beta endpoint `GET /v1/organizations/analytics/cost` to Claude Tag usage in specific spend categories. Claude Tag is Claude in Slack. The filter accepts five values: `dm`, `engaged`, `monitoring`, `proactive` and `scheduled`. Usage that has no category never matches.

```
GET /v1/organizations/analytics/cost?starting_at=2026-03-01T00:00:00Z&claude_tag_categories[]=scheduled&claude_tag_categories[]=proactive
```